A salesperson on an equities desk has a client call coming up and time for only the front page of a new stock report. She needs to know what that page will hold.

The initiating-coverage skill, in the equity-research plugin of Anthropic's anthropics/financial-services repository, prescribes it. According to the Task 5 (Report Assembly) reference, Page 1 of the initiation report must follow an exact institutional format containing:

- an "INITIATING COVERAGE" header
- a rating box
- analyst info
- a chart
- bullets
- a table

The bullets have their own rule: they need bold headers plus specific data, not generic text. The reference lists "Skipping Page 1 format" and "Generic bullets" as two separate pitfalls, and a properly formatted Page 1 is one of its success criteria.